"Symptom, not investigation" also works as a construction rule when writing diagnose-or-fix cases for an agent eval. Under Claude Platform's eval health checklist, the prompt contains what a user would plausibly report, which is the symptom. Everything else is left for the agent to fetch itself, including logs, failing tests and the files involved. A case built this way tests whether the agent can locate the cause.